**I added an `allow` for `"issue_*"` hoping to silence the prompts on issue updates, but Claude keeps asking. Did I typo something?**

Probably not. In the `toolPolicy` of the local GitHub connector in Claude Desktop on third-party inference, an `allow` for a wildcard narrower than `"*"`, such as `"issue_*"`, covers no write tool at all, so the prompts continue. `toolPolicy` is the entry field that sets when Claude asks before calling a tool. With no policy set, Claude asks the user before each call to a write tool outside Auto mode, and that prompt can offer an approval for the rest of the task. Auto mode is the exception: in Claude Desktop 19.39161.1 or later, a task in that mode can call write tools without a prompt.